**A refund function that ignores the policy outcome**

Say your application exposes a refund function to an agent in Claude Managed Agents (beta) and runs every request without looking at the call's policy outcome. The permission policy then does not limit that function, because execution happens in your application and depends on your code honoring each outcome. Functions like this are custom tools. They are among the three things that Managed Agents security settings leave unsecured, together with your MCP servers and self-hosted infrastructure.